Electron `33.0.0` is above Electron 10, so a document that mentions installing `33.0.0` while also saying its sample app currently does not support Electron 10 or above is in conflict with itself. Both statements appear in the README of Zoom's Electron Meeting SDK package, according to the troubleshooting notes for that SDK in the Zoom plugin for Claude (`partner-built/zoom-plugin` in anthropics/knowledge-work-plugins).